**What runs once and what runs on each exchange in a Go SPIFFE client**

A Go program that calls the Claude API with a SPIFFE identity has a setup phase and a recurring phase. The Anthropic Go SDK (`github.com/anthropics/anthropic-sdk-go/v2`) and go-spiffe v2 (`workloadapi` and `svid/jwtsvid`) share the work.

Setup opens a source of JWT-SVIDs, the signed identity tokens that SPIRE issues, a single time and schedules its close. The provider function is the recurring part, since the SDK calls it before each token exchange.

```go
ctx := context.Background()
source, err := workloadapi.NewJWTSource(ctx)
if err != nil {
	panic(err)
}
defer source.Close()

provider := func(ctx context.Context) (string, error) {
	svid, err := source.FetchJWTSVID(ctx, jwtsvid.Params{Audience: "https://api.anthropic.com"})
	if err != nil {
		return "", err
	}
	return svid.Marshal(), nil
}

client := anthropic.NewClient(
	option.WithFederationTokenProvider(provider, option.FederationOptions{
		FederationRuleID: os.Getenv("ANTHROPIC_FEDERATION_RULE_ID"),
		OrganizationID:   os.Getenv("ANTHROPIC_ORGANIZATION_ID"),
		ServiceAccountID: os.Getenv("ANTHROPIC_SERVICE_ACCOUNT_ID"),
		WorkspaceID:      os.Getenv("ANTHROPIC_WORKSPACE_ID"),
	}),
)
```

`option.WithFederationTokenProvider` takes two things: a `func(ctx context.Context) (string, error)` and an `option.FederationOptions` struct, whose four fields here come from environment variables.

The audience string ties this code to the federation rule on Anthropic's side. The rule should always require `audience`, set to the same value that the fetch call (or spiffe-helper) requests. Anthropic then turns away SVIDs issued for other relying parties. Without that matcher, the rule accepts a JWT-SVID for any audience, even one the workload obtained for an unrelated service.

Requests go through `client.Messages.New`, and the reply is a list of content blocks:

```go
message, err := client.Messages.New(ctx, anthropic.MessageNewParams{
	Model:     anthropic.ModelClaudeOpus5_6,
	MaxTokens: 1024,
	Messages: []anthropic.MessageParam{
		anthropic.NewUserMessage(anthropic.NewTextBlock("Hello, Claude")),
	},
})
if err != nil {
	panic(err)
}
for _, block := range message.Content {
	if textBlock, ok := block.AsAny().(anthropic.TextBlock); ok {
		fmt.Println(textBlock.Text)
		break
	}
}
```

The `AsAny()` type assertion picks out a text block, and `textBlock.Text` holds its words.